The caution a person applies to a file from an unknown sender is the right standard for an artifact built by someone else in Claude Cowork. Before opening the link, the recipient should consider whether they trust the person who shared it, and open it only if they do. This guidance covers shared live artifacts, which are artifacts made in Cowork before August 19, 2026.